Years of town council minutes, along with scanned budget charts, sit behind a civic-search tool whose developer wrote a script to chop everything into small pieces and stitch the answers together. The stitched summaries keep missing links between meetings.

Claude Opus 5.6 removes much of the need for chopping. Its context window, the amount of material it can work with in one request, is 1M tokens. It accepts both text and images as input, so the chart scans can go in beside the minutes. The output is text only, up to 128K tokens, which is the limit on the synchronous Messages API.

Both the reliable knowledge cutoff (the date through which the model's knowledge is most extensive and reliable) and the training data cutoff of Claude Opus 5.6 are October 2026. Council decisions made after that belong in the request itself.